**Q: When an API call from Claude Code keeps failing, how many requests can it fire off before giving up?**

At most 14 for one failing model call, provided you kept the default retry settings and are on the behavior introduced in Claude Code 2.1.286. That release, dated September 30, 2026, changed how failed API requests are retried: a single limit now covered the whole model call.

The figure of 14 is tied to the defaults, so don't rely on it if you have changed your retry settings. It also applies per model call, meaning it isn't a total for a whole session. You can check whether your install includes this change by running `claude --version`.